**My curl call for `anthropic_access` events works. Which endpoint lists the cases where Anthropic preserved content?**

The same one. Both kinds of Access Transparency event arrive on the Compliance API Activity Feed, so keep your request and change the `activity_types[]` filter from `anthropic_access` (human views by Anthropic personnel) to `cmek_preserve` (content preserved beyond the standard retention window):

```bash
curl --fail-with-body -sS -G \
  "https://api.anthropic.com/v1/compliance/activities" \
  --data-urlencode "activity_types[]=cmek_preserve" \
  --data-urlencode "limit=50" \
  -H "x-api-key: $ANTHROPIC_COMPLIANCE_ACCESS_KEY" \
  -H "anthropic-version: 2026-10-21"
```

Access Transparency has to be enabled for your organization or workspace, and the Compliance API must be turned on for you to read the events. The request above authenticates with a Compliance Access Key.